**Q: Our reason codes are honestly a mess, and a huge share of stoppages just get tagged "Other". Wouldn't it be more helpful if claude-for-manufacturing tidied them up when a diagnosis hands a downtime record to the report?**

The plugin's downtime record contract deliberately rules that out. Reason codes that are inconsistent or heavily weighted to "Other" are a coverage problem, and reporting that problem as a finding is the job of the consuming skill, `daily-production-report`. If the producing skill, `breakdown-diagnosis`, quietly cleaned the codes up as it emitted them, the report would have nothing left to notice. In the contract's words, "Normalizing on emit would destroy the signal." A missing `reason_code` gets the same handling as an "Other"-heavy set: the report degrades rather than blocks, and it states the coverage problem as a finding.